The principle of least privilege, as applied to Zoom Apps in the Zoom plugin's security guide (anthropics/knowledge-work-plugins), means requesting only what the app really uses. It covers two kinds of permission: OAuth scopes and SDK capabilities. The guide's wording is "Only request the OAuth scopes and SDK capabilities you actually need." It appears directly after the guide's table of data access layers.